**I clicked the speaker button in the Desktop app and heard my "message sent" sound, but I hadn't sent anything. Bug?**

That's intended. When a user turns on theme sound for a Claude Code mod in the Claude Desktop app's Code tab, or picks a volume, the app plays one cue. It chooses the first one your theme defines, checking in this order: `send`, `done`, `tool`, `compact`, `ask`, `error`. Your theme has a `send` cue, so that one won. A theme whose `sound.cues` holds only `done` would play `done` instead, and a theme with `tool` and `error` would play `tool`. The `click` cue isn't in that order. Theme sound requires Claude Code v2.1.329 or later in the Code tab.